**Q: The CA certificate is registered on our new MCP tunnel, but the Helm deployment isn't running yet. Should anything be reaching our servers at this point?**

No. An MCP tunnel on Claude Platform (a research preview feature) has no connectivity until two conditions are both met. The tunnel stack, which is the software you run inside your network with Helm or Docker Compose, has to dial in with the tunnel token, and a CA certificate has to be registered on the tunnel. You have the certificate, so the missing piece is the stack's connection.

The reverse case fails too: a stack that holds the token is not enough while the tunnel has no registered CA certificate. Creating the tunnel in the Claude Console provisions it and assigns a domain, but that step alone establishes no connection.